In a single month, a campaign for the nonprofit Outdoorithm Collective raised $101,000, Anthropic's case study reported. Claude generated the outreach, and a software tool assessed which people in the founders' network should be targeted. The campaign was a pilot, run in March, of something new for a platform that had been built around grant prospecting: the individual donor engagement feature of Kindora.